A graduate student in ecology has noticed that Claude sometimes follows a specialized procedure for her analysis and sometimes answers in a general way. She wants to know what triggers the procedure and how to request it on purpose.

What she is seeing is probably a skill at work. Claude Science is a set of plugins in Claude, and a plugin can bring skills, which are sets of instructions that Claude loads when a task calls for them. Claude can load one on its own when her request matches it. To make the choice herself, she types `/` in the message box and selects the skill she wants. For skills that belong to the plugin named **Claude Science**, she asks for what she wants in the chat.